# How to Create a Patient and a Linked Observation in One FHIR Transaction

These steps follow the bundle reference of the fhir-developer skill in Anthropic's Claude for Healthcare plugin.

**1. Give each entry a request.** Every entry needs a `request` object with a `method` and a `url`. Both entries here are POSTs, and each also carries the `resource` to be created.

**2. Assign a temporary identifier.** A new resource can take a `fullUrl` of the form `urn:uuid:...`, which other entries in the same bundle can use to point to it.

**3. Reference that value.** The Observation's `subject` repeats the Patient's `fullUrl`.

```json
{
  "resourceType": "Bundle",
  "type": "transaction",
  "entry": [
    {
      "fullUrl": "urn:uuid:patient-1",
      "resource": {
        "resourceType": "Patient",
        "name": [{"family": "Smith", "given": ["John"]}]
      },
      "request": {"method": "POST", "url": "Patient"}
    },
    {
      "fullUrl": "urn:uuid:observation-1",
      "resource": {
        "resourceType": "Observation",
        "status": "final",
        "code": {"coding": [{"system": "http://loinc.org", "code": "8480-6"}]},
        "subject": {"reference": "urn:uuid:patient-1"}
      },
      "request": {"method": "POST", "url": "Observation"}
    }
  ]
}
```

**4. Account for the processing order.** The reference states that transactions run by method, whatever the order of entries in the bundle: DELETE, then POST, then PUT/PATCH, then GET. That sequence lets references work correctly within the transaction.

**5. Read the reply.** Success comes back as HTTP 200 OK with a `transaction-response` Bundle. Each created resource has an entry showing its server `fullUrl` and a `response` object:

```json
{
  "fullUrl": "https://fhir.example.org/Patient/123",
  "response": {
    "status": "201 Created",
    "location": "Patient/123/_history/1",
    "etag": "W/\"1\""
  }
}
```

The `location` is versioned, following the pattern ResourceType/id/_history/1, and the `etag` is a weak one, W/"1". The Observation's entry has the same shape, with the location `Observation/456/_history/1`.